**Tunnels API and the Admin API tunnel endpoints**

The Claude API's Tunnels API, with paths under `/v1/tunnels` such as `/v1/tunnels/{tunnel_id}/reveal_token`, supersedes the Admin API endpoints at `/v1/organizations/tunnels`. The superseded Admin API endpoints have not been removed outright: they remain available during a migration window. The Tunnels API itself is in research preview, requires the header `anthropic-beta: mcp-tunnels-2026-06-22`, and may change without a deprecation period.